**Code review: moving the Claude Cookbook memory demo into a production service**

A teammate has copied the startup code from the Claude Cookbook memory and context management notebook (May 22, 2025) into a Python review bot. The bot uses Claude's memory tool, which stores what Claude learns as files handled by client-side code.

```python
import os
from memory_tool import MemoryToolHandler

MODEL = "claude-sonnet-4-6"
if os.getenv("ANTHROPIC_MODEL"):
    MODEL = os.getenv("ANTHROPIC_MODEL")

memory = MemoryToolHandler(base_path="./demo_memory")
memory.clear_all_memory()
```

**Blocking: `memory.clear_all_memory()`.** This call deletes every memory file. The notebook includes it so that rerunning the demo yields consistent results from a clean slate. In a service, the same line would permanently erase the patterns Claude has learned each time it executes. Weigh a full wipe carefully before keeping it, and consider deleting files selectively or arranging memory into project-specific directories.

**Fine as written: the handler.** Importing `MemoryToolHandler` from `memory_tool` and constructing it with `base_path="./demo_memory"` matches the notebook. The conversation helpers live elsewhere, in `memory_demo.demo_helpers`, so they need a separate import.

**Worth knowing: the model lines.** `claude-sonnet-4-6` is the alias for Claude Sonnet 4.6, and the notebook uses the alias to receive automatic updates. Any value in the `ANTHROPIC_MODEL` environment variable takes priority over it, so check the deployment environment when the bot reports an unexpected model.

**Suggestion: the driver.** The ticket says the bot must inspect each response before it continues. `run_conversation_loop()` keeps going until Claude stops using tools, whereas `run_conversation_turn()` returns after one API call. The second helper offers the fine-grained control that this requirement calls for.